Henrik runs IT for a furniture manufacturer. He hoped to stop buyers from giving an inventory tool blanket approval in Excel, so he added a per-tool rule to it. The whole inventory tool then vanished from the buyers' menu without explanation.

Henrik had put a rule in the MCP server's "Tool policy" in the Enterprise Admin Console. The Claude for Microsoft 365 add-in can't apply tool rules, so it doesn't connect to a server that has any rule, whatever its value, even "allow". A tool policy therefore can't remove the "Always allow" button from an approval card. It removes the server from the add-in instead.

Claude Desktop uses the same rules. If Henrik deletes a rule to bring the server back, a tool set to "blocked" can run in both Claude Desktop and the add-in. Keeping the rule keeps the server out of the add-in.